Program staff at a youth mentoring nonprofit keep asking their deputy director which tasks they may bring to Claude, and he has no document to point to. He wants something short, agreed on soon, and shaped by what his colleagues think. Anthropic's on-demand webinar "Claude for Nonprofits: An Admin's Guide to Data Handling and AI Policy" presents a one-page AI use policy template for this purpose. The template sorts uses into three groups: what is encouraged, what is off-limits, and what needs asking first. The session also shows how to get the policy drafted and signed in a week, and it starts that process from an easier way to get staff input. The webinar walks live through the Claude Academy tutorial "Claude for Nonprofits: Data handling and your AI use policy".